**Did the grant to Anthropic's service account go through?**

After a failed verification of a customer-managed encryption key (CMEK) on Google Cloud KMS, you may want to confirm that Anthropic's service account holds its grant on the key. You need four values to look: the key's name, your project ID, the region and the key ring's name. Put them into `gcloud kms keys get-iam-policy`:

```bash
gcloud kms keys get-iam-policy <your-key-name> \
  --project=<your-project-id> \
  --location=<region> \
  --keyring=<your-keyring-name>
```